**Read limits and the sandbox in Claude Desktop SSH sessions**

When a user opens an SSH remote session in Claude Desktop, Claude Code runs on the remote host rather than on the user's device. What the host has installed therefore decides how much of the organization's policy takes effect.

The managed setting `blockReadsOutsideWorkingDirectories` shows this clearly. It affects two ways of reading files. Claude's file tools are confined by the key on every host. Shell commands are different: hiding files from them takes Claude Code's sandbox dependencies on the host. If those are absent, or the host runs Windows, a shell command can read outside the working directories, and only some commands need approval.

Attachments have their own rule. A file that the user attaches remains readable with the key set. The exception is a Windows host, where the key puts both attachments and the session's plugin files beyond the reach of the file tools.

Because so much depends on the sandbox, Claude Desktop 2.26454.0 or later asks Claude Code on the host whether the sandbox from the policy is both turned on and running. An unconfirmed sandbox doesn't end the session. Work continues, and shell commands can run outside the sandbox. Administrators who want a stricter outcome can refuse sessions on hosts where the sandbox can't start, or require the sandbox in the host's own settings.

A Linux host that lacks the dependencies is one cause of the status reason `cannot_start`, which means turned on but not running. The session then says that shell commands on the host "are running outside your organization's sandbox, which couldn't start". Check the host first, then install the dependencies on it and start a new session.